# Questions and answers for anthropic-sdk-ruby contributors

**How can I find the commands available in the Anthropic SDK for Ruby repository?**
Run `bundle exec rake` with nothing after it. On its own, `rake` shows all runnable commands.

**Which command previews the documentation?**
Use `bundle exec rake docs:preview [PORT=8808]`.

**Where is the SDK's documentation, and how do I propose an edit?**
It is at platform.claude.com/docs/en/api/sdks/ruby. The repository's CONTRIBUTING.md asks that suggested changes be raised by opening an issue.

**Why does Sorbet report "Duplicate type member" while I edit the library?**
That error is spurious, and it is present for each generic type in the `*.rbi` files. The cause is that `*.rb` and `*.rbi` files are colocated in the same project.

**Why does Sorbet's go to definition land in the wrong place?**
The same colocation is responsible. Sorbet might get confused and may not always navigate to the correct location. Apart from these two caveats, Sorbet should mostly work out of the box for direct editing of the library.

**Will applications that use the gem see those Sorbet problems?**
According to the contributing guide, they should not otherwise manifest when the library is used as a dependency.

**Which Ruby versions does GitHub CI use?**
Formatting is checked on Ruby 3.4.9, linting happens on Ruby 3.4, and the tests run on the newest Ruby 3.2 release.